**Troubleshooting a 400 on approval**

A 400 error in reply to an approval or rejection in Claude Managed Agents, which is in beta, can mean the targeted call was never waiting for you. It may already have been allowed, or the server may have denied it under `auto`, the policy in which the server evaluates each call. A denial of that kind stands regardless of what the client sends. Check that the event's `evaluated_permission` is `ask` before you send `user.tool_confirmation`.